**Giving a feature to only some members in Claude Enterprise**

An admin who wants only the Marketing team to have Cowork might expect to leave Cowork off for the organization and grant it in one custom role. In Claude Enterprise that gives access to no one, because a role can't unlock a feature that is disabled for the whole organization. Custom roles decide per-member access only once the feature's organization-level toggle is on. The working setup is to enable that toggle and grant the feature in the chosen custom role.